Suppose a coding agent should work unattended but must always get approval before it deploys. On Claude Fable 5.1, the developer names that confirmation, along with any others the product requires, in a sentence inserted after the opening sentence of the autonomy block, the system prompt addition that tells the model the user isn't watching. Testing on real tasks should follow, because the same block can also lower the model's tendency to ask questions when a request is ambiguous.